`updated_at` on a Claude Compliance API local session is the RFC 3339 UTC timestamp of the session's last retained inference call. It is always at or after `created_at`, the time of the first retained call. When a session spans the child organization's retention boundary, calls older than the boundary are no longer reflected. Retention removes only the oldest calls, though, so `updated_at`, unlike `created_at`, is unaffected until the entire session has aged out.